**Evaluating an FX carry trade with LSEG data**

To judge whether a currency pair offers a carry trade opportunity, an analyst can bring together its spot rate, forward points, the term structure of carry, its volatility risk and its price history. LSEG supplies FX pricing, forward curve, volatility surface and historical data tools that cover these pieces. The command that combines them into one evaluation is `/analyze-fx-carry`, part of the partner-built LSEG Financial Analytics Plugin. It is defined in `plugins/partner-built/lseg/commands/analyze-fx-carry.md` in the anthropics/financial-services repository on GitHub.